**Read the logs first, then remove the container**

A Docker Compose connect token switch for a Claude Enterprise MCP tunnel starts a second tunnel client and checks its logs for `relay authenticated`. When the check prints nothing twice, or prints `at capacity`, the second client has to be removed. Find out why it failed before deleting it, and use the shell where the switch ran, because `$NEW` holds that client's container ID there. The two commands, in order, are:

```bash
docker logs "$NEW"
docker rm -f "$NEW"
```